When Claude Code can't talk to an LLM gateway (the proxy between Claude Code and the model provider), it helps to know whether the gateway or your own setup is at fault. Testing the URL and credential before launching `claude` separates the two, and the way to do it is a one-token request sent straight to the gateway. A settings file alone isn't enough for this test. The test commands take their values from the shell, so run exports like these first:

```bash
export ANTHROPIC_BASE_URL=https://llm-gateway.example.com
export ANTHROPIC_AUTH_TOKEN=sk-gateway-key
```